**A 503 right after connecting your bucket**

A developer building a travel-itinerary generator has just set her Claude Platform workspace to use her company's Google Cloud Storage bucket. Her first trial call to the Messages API fails with a 503, and she wonders whether to undo the setup.

She should read the error code first. The workspace uses customer-owned storage in Enterprise Frontier Safeguards (EFS), a beta offering that keeps a workspace's Sealed Safety Data in the customer's own bucket. On Claude Platform, if Messages API requests to the workspace return a 503 error with the code `storage_not_ready`, the fix is to try again in a minute.

The trial calls themselves have two requirements. They must use a credential for the workspace being tested, and they must contain no sensitive data. After sending them, she lists the bucket's `slab/` folder to confirm that new objects arrive.